# How to run the Chat SDK research analyst locally

These steps start the Chat SDK × Claude Managed Agents quickstart, found at `managed-agents/chat-sdk` in anthropics/claude-quickstarts. It is a browser chat with a research analyst.

**1. Check the prerequisites.** You need Node 22.9 or later and Anthropic auth. Auth can be an API key, or you can run `ant auth login` once.

**2. Choose a route.** For the guided route, let Claude read the project's `skill.md` and drive the whole setup:

```bash
cd managed-agents/chat-sdk
claude "walk me through setting up the Chat SDK and Claude Managed Agents"
```

To do it by hand, run these commands in the same directory:

```bash
npm install
cp .env.example .env
npm run setup
npm run dev
```

**3. Fill in `.env`.** The npm scripts read every setting from this file through `--env-file-if-exists`. Add `ANTHROPIC_API_KEY` after copying the file, or skip it if you ran `ant auth login`, since the SDK then discovers the CLI credentials. `npm run setup` is a one-time step that creates the agent and its sandbox environment and prints their IDs. Paste them in as `CLAUDE_AGENT_ID` and `CLAUDE_ENVIRONMENT_ID` before starting the server, because both are required.

**4. Ask for a brief.** With `npm run dev` running, open http://localhost:3000 and request a brief on any topic.

**5. Know what to expect from streaming.** The README says that token previews (`event_deltas`) are gated per organization while the 2026-07-01 Managed Agents update rolls out. If your organization is without the gate, everything still works, and replies arrive whole instead of streaming.